**The access request never shows up on an Android phone**

Suppose someone asks Claude to check their calendar availability and no request for access appears on screen. Three checks apply. The relevant app, here a calendar, has to be both installed and set up on the device. The phone's Android operating system should be current. The permissions already granted to Claude can be reviewed in the device settings under Settings > Apps > Claude. Together these cover the troubleshooting for missing permission prompts in Claude for Android.